**Keeping edits off the original model when adapting it**

To make sure changes land in a copy and leave the plant's earlier model untouched, the `rfq-to-quote` skill in Claude for Manufacturing brackets its edits with checks. No write happens until a new document, named `<inquiry>_L<line>_<part>_R<rev>`, has been saved from the prior model and confirmed as active. An integrity check verifies that the copy's contents match the original exactly. After the parameters are applied, the regeneration is verified, the result is read back and the integrity check runs again. Finally the prior model's version is confirmed unchanged. This sequence belongs to Path B, the route for adapting a different part's model in Fusion.